Preparing for a contract renewal, a vendor manager at a media company opens the Claude member list and sees two kinds of seat. She wants to know whether the split will survive into the next term.

If Organization settings > Members shows **Chat** and **Chat + Claude Code**, the company is one of the existing usage-based Claude Enterprise organizations still on legacy seat types. At the next contract renewal, on signing a new contract, the plan moves to the single Enterprise seat, which includes Claude Code, Cowork, Chat and more. HIPAA-ready Enterprise organizations are excluded: they are provisioned with the two separate seat types and are not eligible for the single seat. Questions about an upcoming renewal go to the organization's Anthropic Contact or the Sales team.